A detailed weather report for every major US city may be cut off at a 1024-token budget. In TypeScript, the beta Claude tool runner can discard that partial reply and resend the turn with more room. Watch for `message.stop_reason === "max_tokens"`, stop with `break` if `runner.params.max_tokens` has reached your own ceiling (8192 below), and otherwise double the limit. The truncated message stays out of history because the change goes through `setMessagesParams()`.

```typescript
for await (const message of runner) {
  if (message.stop_reason !== "max_tokens") continue;
  if (runner.params.max_tokens >= 8192) break;
  const doubled = Math.min(runner.params.max_tokens * 2, 8192);
  runner.setMessagesParams((params) => ({ ...params, max_tokens: doubled }));
}
```